**Example 200 response from Stream Events**

Stream Events, the beta Managed Agents endpoint at `GET /v1/sessions/{session_id}/events/stream`, answers with server-sent events. Its example 200 response shows one such event, a user message in which someone asks about an order. A user message is only one of the many event types that the stream can carry.

```json
{
  "id": "sevt_011CZkZGPp1iBcp4kaQSihUm",
  "content": [
    {
      "text": "Where is my order #1234?",
      "type": "text"
    }
  ],
  "type": "user.message",
  "processed_at": "2026-03-15T10:00:00Z"
}
```